**Reading an abbreviated key, its actor and its Workspace**

A string like `sk-ant-api03-R2D...igAA`, with the middle elided, is how a Claude API key appears in the example output of List API Keys (`GET /v1/organizations/api_keys`, beta); the field is named `partial_key_hint`. In that same example, the object `{"type": "user_actor", "user_id": "user_01WxYzAbCdEfGhJkMnPqRsTu"}` identifies the user the key acts as and sits under `principal`. The object `{"type": "workspace", "workspace_id": "wrkspc_01AbCdEfGhJkLmNpQrStUvWx"}` names a Workspace and sits under `scope`.